**Variant rows**

Variant rows make up the body of the variant manifest in Anthropic's claude-for-manufacturing plugin, one row per variant. Each row requires `variant_id`, which is stable and traceable to its parameter set; `parameter_values`, with one entry per parameter in the header's `parameters_varied`; `status`; and `source_ref`, which says where the row's values came from. `document_ref` is optional and absent on a hand-authored row. `analysis_results` is optional too. An excerpt of a generated row:

```yaml
- variant_id: V-001
  parameter_values: { wall_thickness: 3.0, rib_count: 2 }
  status: generated
  document_ref: "fusion://Fairview/BracketUpper-V001/v1"
```